A procurement lead has a vendor's data terms that mention processing in another country but say nothing about the legal basis for moving the data there. She wants to know how serious the omission is.

In the dpa-review skill from Anthropic's claude-for-legal repository (privacy-legal plugin), this gap is rated red (🔴). The skill reviews a Data Processing Agreement (DPA) and counts issues in its memo by colour:

```markdown
**Issues:** [N]🟢 [N]🟡 [N]🟠 [N]🔴
```

The red rating applies when two conditions hold together: there is an international transfer, and the transfer mechanism is missing. A transfer mechanism is an arrangement such as Standard Contractual Clauses. The skill states the reason directly: "there is no lawful transfer mechanism."